**Measuring the quality of prompts**

To measure how good their prompts are, students can learn to write production prompt evaluations. Anthropic devotes a course to this skill, and its README summary reads: "learn how to write production prompt evaluations to measure the quality of your prompts." Listed fourth in the anthropics/courses repository on GitHub, the course goes by the title Prompt evaluations.